A developer on a newsroom research assistant has created a Managed Agents session and stored its ID in `SID`. She now needs to give the agent its task. Her first attempt was `curl` with hand-written JSON, and the shell quoting kept breaking.

The `ant` CLI, which offers each Claude API resource as a shell subcommand, sends the instruction as an event of type `user.message`:

```sh
ant beta:sessions:events send --session-id "$SID" \
  --event '{type: user.message, content: [{type: text, text: "Summarize X"}]}'
```

`--session-id` selects the session. `--event` carries the event, whose `content` is a list holding a `text` block with the message. The `beta:` prefix supplies the `anthropic-beta` header that she would otherwise add to `curl` herself.

If she wants to watch the reply live, she should open `ant beta:sessions:events stream` before sending, because it only delivers events emitted after it opens.